**Q: I'm onboarding a payer into the fraud-detection skill from Anthropic's anthropics/healthcare repo. I was planning to build the member tables by pulling distinct patient IDs off the claims. That's the intended route, right?**

No. The skill's LOAD-CLAIMS.md guide, which covers mapping a payer's raw claims into the canonical schema, says the beneficiary side of the corpus comes from the payer's member master / 834 enrollment feed, not from claims. Two tables carry that side: `members`, with one row per person, and `enrollment`, with one row per contiguous coverage span. Both are filled from the member master or 834 feed. They are two of the six canonical tables, alongside `claims`, `claim_lines`, `claim_dx` and `inpatient_stays`.